# Questions reviewers ask about Compliance API coverage

The answers apply to claude.ai content retrieved by Claude Enterprise organizations.

**Is a downloaded attachment byte-for-byte what the user uploaded?**
Not always. The file content endpoint returns the stored form. An image may be a processed copy. Certain chat documents, for example Word, PowerPoint and some PDF files, are kept as the text that claude.ai extracted. You receive that text with the original file name, and the Compliance API offers no way to get the original.

**Does a Claude Docs download include comments and history?**
It doesn't. The call `GET /v1/compliance/apps/code/artifacts/{artifact_id}/content?multi_file_format=zip` delivers the document's current text as a ZIP archive, with a Word (.docx) file for each tab that has text. Comments, uploaded files and edit history are left out. This download is in beta.

**When a chat continues in a cloud session and Claude hands work to a subagent, what can I see?**
Get chat messages shows the handoff, its outcome, and the files and artifacts that the subagent creates or sends. For the subagent's other tool calls, including web and connector calls, read the remote session transcript. The transcript doesn't flag them as coming from a subagent. If the subagent itself runs a skill or a further subagent, the calls inside those may not be returned.

**Can I get a log of the network connections that a cloud session tried to open?**
No endpoint provides one. The tool calls and results returned by the endpoints are the only view of a session's network activity.